"Reply with JSON only" is the last line of every prompt in a ski-school booking system written in Java, and the parser still has a cleanup step for stray sentences. The team would like to delete both.

Structured outputs on the Claude API make the response follow a JSON schema sent with the request. In the Claude Java SDK, a finished `JsonOutputFormat.Schema` (called `schema` below) is wrapped in a `JsonOutputFormat`, which becomes the format of an `OutputConfig`. Both classes come from `com.anthropic.models.messages`:

```java
import com.anthropic.models.messages.JsonOutputFormat;
import com.anthropic.models.messages.OutputConfig;

AnthropicClient client = AnthropicOkHttpClient.fromEnv();

OutputConfig outputConfig = OutputConfig.builder()
    .format(JsonOutputFormat.builder().schema(schema).build())
    .build();

MessageCreateParams createParams = MessageCreateParams.builder()
    .model(Model.CLAUDE_OPUS_5_6)
    .maxTokens(1024)
    .outputConfig(outputConfig)
    .addUserMessage("Extract the booking: two adults want a snowboard lesson on Sunday.")
    .build();
```

Sending `createParams` with `client.messages().create(createParams)` asks `claude-opus-5-6` for JSON, delivered in the text content block. Remove unsupported schema features beforehand, because they return a 400 error.